**We verify logs for several child organizations. Will `key_hash` differ for each one, and can I treat it as the key's ID?**

Neither. In the Access Transparency transparency log (beta, Compliance API), `key_hash` is the first 4 bytes of `fingerprint`, the SHA-256 over the DER `SubjectPublicKeyInfo`. That is the ECDSA note-verifier rule, and it covers only the key bytes. It differs from the name-dependent key ID that the base signed-note format defines for Ed25519 keys, so the same key has the same `key_hash` under any origin (the string that names an organization's log). Its job is to match a key to a checkpoint's signature line. It is a selector and not an identity.